**How to move a Claude legal summarizer from testing to production**

These steps apply to a system that extracts text from legal documents and sends it to the Claude API for summarization.

1. **Evaluate against your success criteria.** Prompts often need testing and optimization before they are production ready. Build an empirical evaluation that pairs quantitative methods with qualitative ones. The candidates include ROUGE, BLEU and contextual embedding similarity, which compare output with reference summaries, along with LLM-based grading and human evaluation.

2. **Have legal experts validate a small sample.** Expert review takes much time and money when applied to a large volume. A common practice is to have experts assess a few generated summaries as a check before deployment. The same experts can supply the reference summaries.

3. **Add a notice about AI generation.** A mistake in a summary could expose your organization or your clients to legal liability, so learn what such errors would imply. Provide a disclaimer or legal notice that says the summaries were generated by AI and should be reviewed by legal professionals.

4. **Cover every input format.** A prototype might read only PDFs, but real intake can also include Word documents and text files. List the formats that you expect and confirm that the extraction pipeline converts each one.

5. **Send requests in parallel for large collections.** Claude might take up to a minute to summarize a long document with many tokens. Running API calls in parallel lets a big collection finish in a reasonable time. Consult Anthropic's rate limits to find the maximum number of calls that can run at once.